A heating and cooling shop owner has picked a technician to meet, and her draft email has swelled to five paragraphs about why the company is a great place to work.

The hiring-screener skill in Anthropic's Small Business plugin says an interview invitation should be short, because its aim is to get a time on the calendar, not to sell the job yet. It carries four things: that the candidate is moving forward, what the interview is (who, how long, in person or call), two or three specific time options, and anything to bring, such as a license, references or tools. The skill's example includes these lines:

```
It's about 45 minutes with me at the shop on Vernon. Any of these work?
  Tue Jul 29, 8am
  Tue Jul 29, 2pm
  Thu Jul 31, 8am

Bring your 608 card if you have it handy.
```